Your firewall or identity provider may have to take over some access control after a rollback of self-hosted Claude Managed Agents. The limits in question are host lists defined on an individual environment and edits to a role's permitted actions. Neither has any effect on release 0.18.0 or earlier, so those are the rollback targets that call for outside enforcement.